An engineering manager at a mobile games studio already lets developers use an AI helper while they type code. His frustration is that planning and release work get none of that help, and he wants a way to coordinate AI workers at every stage of a project.

GitLab's listing on the Claude Marketplace describes a product aimed at that gap: GitLab Duo Agent Platform. According to the listing, it lets teams orchestrate Claude-powered AI agents across the full software lifecycle. To orchestrate here means to direct and coordinate several agents, and the lifecycle is the whole path by which software is planned, built, secured and shipped. The claim is GitLab's listing's own, and its scope is what matters to the manager: the agents are described as working across all stages instead of only during coding.